**A missing `inference_hooks_not_checked_reason` doesn't prove a check ran**

*Q: If a Claude Compliance API upload event has no `inference_hooks_not_checked_reason`, I can count that file as checked by Inference hooks, right?*

That conclusion isn't safe. On `claude_file_uploaded` activities from `GET /v1/compliance/activities`, this field explains why a file was stored with no verdict from the Inference hooks endpoint. Its values are `"circuit_breaker_tripped"`, `"failed_open"` and `"unspecified"`.

The field is absent when the file was checked, but it is also absent in four other cases:

- in shadow mode;
- when the Inference hooks rollout percentage left the file out;
- where no check applies to the upload;
- on records from before the field existed.

A present value means no verdict was obtained, while an absent one leaves the question open.